Developers at a game studio complain that waiting for answers during coding sessions breaks their concentration. They don't want to drop to a weaker model, and the studio is willing to pay more for speed.

Fast mode fits this. It gets significantly quicker answers out of some Claude models with no loss in quality, at a higher price per token. In Claude Desktop on third-party (3P), version 20.10192.0 or later, it is offered in Code sessions, and only for models that the administrator has marked. The administrator sets `supportsFastMode` to `true` on the model's entry in `inferenceModels`, the key that lists the picker's models:

```json
{ "name": "claude-opus-5", "supportsFastMode": true }
```

Developers then turn fast mode on in their Code sessions. The provider must offer fast mode for that model, so the administrator checks this before marking it.